# Troubleshooting: quiet failures on self-hosted Claude Managed Agents

Several differences between a self-hosted Claude Managed Agents server and the hosted service show up as something missing, without a failed request to explain it.

## A session started, then stopped making progress

**Cause:** No worker is polling the session's environment. A self-hosted server lets the session start anyway, and the session stalls with no error at the first call that needs a worker.

**Fix:** Keep a worker polling each environment. MCP and web tools don't need a worker, so a session can use them successfully and still stall later.

## The agent never uses web tools

**Cause:** Web tools haven't been set up on the server. Until they are, an agent with the default toolset simply runs without them, and you get no error.

**Fix:** Configure the server setting for web tools. A related symptom is visible: before setup, you can't save an agent that names a web tool and leaves that tool on.

## The webhook endpoint receives nothing

**Cause:** A self-hosted server doesn't send webhook notifications.

**Fix:** Follow sessions on the event stream, and have workers poll for work.

## A filter on `rescheduling` is always empty

**Cause:** That status never appears on a self-hosted server. While a retry is under way, the session stays `running`.

**Fix:** Watch the event stream for `session.error` events whose `retry_status` has the type `retrying`. The field is named `retryStatus` in the Java and PHP SDKs and `RetryStatus` in the C# and Go SDKs.